**Need a test fixture: third-party tool call for Inference hooks**

*I'm writing unit tests for our AI security server before any connector traffic exists. What shape should I mock?*

Use this `tool_use` block, which represents a tool on an MCP server inside a tool call frame from Inference hooks (Claude Enterprise only):

```json
{
  "type": "tool_use",
  "id": "toolu_01GhIjKlMnOpQrStUvWxYzAb",
  "tool_name": "crm_search",
  "input": {
    "query": "accounts renewing in Q4"
  },
  "tool_info": {
    "type": "third_party",
    "toolset_name": "crm",
    "origin": "https://mcp.crm.example.com",
    "verified_origin": true
  }
}
```

The name lives in `tool_name` and the model's arguments in `input`. Here `verified_origin` is `true`, meaning Anthropic connects to that server itself. Add fixtures with sparser `tool_info` objects as well, because only `type` is present on every tool.